To see the most an organization can spend on the Claude API in a calendar month, or to set a self-chosen spend limit, open `platform.claude.com/spending/spend-limits`, which is Spend limits in the Claude Console. To find out the usage tier and the limits currently in force, go to `platform.claude.com/spending/rate-limits`, the Rate limits page. The tier label there always reads **Custom tier** for organizations on Claude Models on Google Cloud (Anthropic managed) or Claude Platform on AWS.